Web search in Claude was the subject of an entry that Anthropic posted to the Claude changelog on December 16, 2026, titled "Web search turns on by default." The entry announced that on January 15, 2027, web search would turn on for existing Claude Enterprise organizations that haven't saved a setting for it. Organizations with HIPAA or CMEK aren't affected by the change, and neither are organizations on K-12 programs. Web search lets Claude search the web and read linked pages.